The Postiz plugin for Claude Code handles both media uploads and analytics for social media. Uploads cover four kinds of media: images, videos, audio and documents. Analytics tracking works at two levels, covering engagement for a platform as a whole and engagement on an individual post. Sample prompts in its claude.com marketplace listing include "Upload this image and create a post with it on Instagram" and "Show me analytics for my recent posts".